**Our automation logs in to an account first, then hands the browser to Claude. Can we turn on `javascript_exec` for that flow?**

Leave it off there. In the Claude API's browser use tool (`browser_toolset_20260801`), `javascript_exec` is an optional member, disabled by default, whose code runs in the page's context with the page's full privileges, including its cookies, storage, and same-origin requests. Enable it only in sessions that hold no credentials.

In sessions that do qualify, take three more steps:

- Keep your domain allowlist in force.
- Treat the returned value as untrusted input.
- Log the code Claude emits.

When implementing it, expect the `text` input to be an expression, not a `return` statement. Your application runs it and sends back the value of the last expression as text.